For Claude Opus 4.5 (`claude-opus-4-5-20251101`), the announcement of November 23, 2026 gave one shared retirement date to the Claude API, Claude Models on Google Cloud (Anthropic managed), and Claude Platform on AWS: January 22, 2027. Anthropic operates all three. That date did not extend to the partner-operated platforms, Amazon Bedrock and Claude Models on Google Cloud (Google managed), whose operators set their own retirement schedules. A developer on either partner platform finds the applicable date in that platform's model table. Retirement is the point at which requests to a model begin to fail.